Bike-shop customers text in repair requests, and some include the frame number. The shop's developer retries the Claude Opus 5 call whenever the number is in the text but absent from the JSON.

Retries can give way to a schema change. With structured outputs on Claude 5.5 and earlier models, an optional property listed ahead of a required one can be skipped. The first remedy marks all properties as required and allows `null` where input might lack a value:

```json
{
  "type": "object",
  "properties": {
    "frame_number": { "type": ["string", "null"] },
    "problem": { "type": "string" }
  },
  "required": ["frame_number", "problem"],
  "additionalProperties": false
}
```

Each property that allows `null` counts toward the limit of 16 union-type parameters across a request's strict schemas. If `frame_number` stays optional instead, it belongs after the required properties.